**Questions and answers about the Type plugin for Claude**

*What does the plugin connect Claude to?*
Type's listing in the Claude marketplace says the plugin connects Claude to a team's conversations, documents, skills, and business tools, "so you can move from understanding the work to getting it done."

*Which listed tools have "publish," "access" or "share" in their names?*
Three contain "publish": `type_apps_publish`, `type_apps_publish_first` and `type_apps_get_publish_approval`. Two contain "access": `type_apps_get_access` and `type_apps_set_access`. One contains "share": `type_apps_share`.

*What are the remaining app tools called?*
Ten more carry the `type_apps_` prefix: `type_apps_checkout`, `type_apps_deploy_development`, `type_apps_get_build`, `type_apps_list`, `type_apps_logs`, `type_apps_prepare`, `type_apps_resolve`, `type_apps_resolve_session`, `type_apps_save_source` and `type_apps_scaffold`. That brings the app group to sixteen.

*Are any tools listed for automations?*
Yes, there are three: `type_automations_history`, `type_automations_status` and `type_automations_test`.

*What are Channels, and which tools refer to them?*
Channels, together with Spaces, are where work in Type stays organized so that the team can find it and build on it. The listing names four channel tools: `type_channels_archive`, `type_channels_create`, `type_channels_list` and `type_channels_merge`.

*Is there a tool with an authentication prefix?*
One listed tool has it, `type_auth_status`.

*What determines a user's access through the plugin?*
The listing gives two factors: the Type organization picked during sign-in, and the permissions the user already holds.